A trade journalist covering Korean retail asks whether the shopping channel behind the Moni assistant is also automating checks against national product safety rules. Anthropic's case study on Lotte Homeshopping says that, at the time it was written, the company was integrating automated verification systems for regulatory requirements like KC certification, which is Korea's product safety standard. The work was described as in progress, not finished. It followed the rollout of Moni, the Claude-powered assistant that supports product partners through quality assurance. Regulatory compliance markings were among the things partners had to verify before any product could go live.